Getting a company's HR and workforce data from UKG into Claude is done via the UKG MCP server, according to a plugin listing in the Claude marketplace. The data in question covers areas such as org charts, leave balances, pay statements and published policies. The plugin that makes this connection is called UKG Anywhere for Claude, and its marketplace page offers an "Add to Claude" link.